Computer use, Claude's screenshot, mouse, and keyboard tool for desktops, has one shared model list on four platforms: the Claude API, Claude Models on Google Cloud (Anthropic managed), Claude Models on Google Cloud (Google managed), and Microsoft Foundry (hosted on Anthropic). All access goes through the Messages API.

- **Available:** Claude Fable 5.2, Fable 5.1, Fable 5, Mythos 5.2, Mythos 5.1, Mythos 5, Opus 5.6, Opus 5.5, Opus 5, Opus 4.8, Sonnet 5.6, Sonnet 5.5, Sonnet 5, and Haiku 5.5.
- **Beta:** Claude Opus 4.7, Opus 4.6, Opus 4.5, Sonnet 4.6, and Haiku 4.5.